Before assigning anyone to read a measurement handbook, a startup's chief technology officer wants to know what ground it covers. The Claude Code ROI Measurement Guide, kept in the GitHub repository anthropics/claude-code-monitoring-guide, includes five areas. Telemetry setup comes with a complete Prometheus and OpenTelemetry configuration for collecting usage data. Cost analysis presents real usage patterns and pricing breakdowns across different plans. Productivity metrics are key indicators for measuring developer efficiency. ROI calculations give a framework for calculating return on investment. Automated reporting integrates with Linear for productivity reports. With that list, the officer can match his questions to the guide: a question about plans and pricing belongs to cost analysis, while a question about whether Claude Code earns back its cost belongs to the ROI framework.